**Which field tells me who a Claude Academy enrollment belongs to?**

*I want to join course records to my team roster by email, in Python.*

Look at `actor`. In the Admin API's enrollment object (one member's record in one course), an actor whose type is `user_actor` has both a `user_id` and an `email_address`. Anthropic can add types of actor, so check the type before touching the other fields:

```python
import anthropic

client = anthropic.Anthropic()

for enrollment in client.organization.academy.enrollments.list(
    order_by="updated_at", order="asc", limit=1000
):
    if enrollment.actor.type == "user_actor":
        print(enrollment.actor.email_address, enrollment.actor.user_id)
```

The call needs a Claude Enterprise organization without HIPAA readiness enabled and an Enterprise Admin API key with the `read:academy` scope.